**Reference card: routing Claude Managed Agents webhooks to the right owner**

Six webhooks report conditions that call for attention in Claude Managed Agents. The product is a beta feature (header `managed-agents-2026-04-01`), offered in beta on the Claude API, Amazon Bedrock, Claude Platform on AWS, and Claude Models on Google Cloud (Anthropic managed). The last column is one team's example of who receives each alert.

| Webhook | What it helps you catch | Example owner |
| --- | --- | --- |
| `session.status_idled` | A session went idle, for any reason, such as waiting for approval | Approver on duty |
| `session.budget_reached` | A session reached a budget | Project owner |
| `session.status_terminated` | A session terminated | Project owner |
| `deployment_run.failed` | Scheduled runs that fail to start a session | Scheduling owner |
| `deployment.paused` | Scheduled runs that fail to start a session | Scheduling owner |
| `vault_credential.refresh_failed` | An MCP OAuth credential that cannot refresh | Integrations owner |

Three rules apply alongside the table.

First, the receiving endpoint verifies the signature on each delivery.

Second, `session.status_idled` does not by itself mean that an approval is due, because it fires on every transition to idle.

Third, the table is only half of the monitoring. A delivery can be missed, so a scheduled job also lists sessions and checks the idle ones. Where sessions use async tools, the job examines `running` sessions as well, looking for tool calls that wait for an answer.